Grace handles offboarding at a fintech startup, and a backend developer leaves on Friday. Her draft checklist has a single line for the coding assistant: delete the person from the organization.

That isn't enough for Claude Code managed through the Enterprise Admin Console, because removing someone from the organization doesn't change their access to the company's model provider or gateway. Grace needs three steps, in this order:

1. Remove the developer's access to the provider or gateway, including the step that matches how they sign in there.
2. Ask the developer to run `claude auth logout` in their terminal. This signs them out and deletes the stored copy of the organization's settings. If they can't run it, go on to the next step.
3. Remove the developer from the organization, at which point Anthropic revokes their sign-in.